**What should the first request after a do-it-yourself summary look like so Claude Mythos 5.2 doesn't reject old reasoning?**

It should contain the summary and the new user turn, with nothing older. Claude Mythos 5.2 has preserved thinking: the Claude API checks every replayed `thinking` block against the conversation that produced it. The recommended client-side shape, called simple compaction, condenses the conversation into one plain user message and replays no earlier turns and no earlier thinking.

```python
messages = [
    {"role": "user", "content": summary_text},
    {"role": "user", "content": new_user_turn},
]
```

Since the summary is an ordinary user message, no thinking block remains that could fail the check. Wait until any pending `tool_use` has its `tool_result` before compacting, and consider server-side compaction or context editing first, because those are the preferred options.